HubSpot's listing in the Claude marketplace names four situations in which its integration for Claude is useful: pre-call prep, pipeline reviews, campaign attribution and full account visibility. The listing closes its description with three qualities that it attributes to the integration, in the words "Permission-aware, real-time, secure." The integration's general role is to bring HubSpot customer context into Claude.